The Synopsis title rules in the clinical-trial-protocol skill (anthropics/healthcare, Anthropic's GitHub repository) list five elements for the full study title: the study type, such as "A Randomized, Double-Blind, Placebo-Controlled"; the phase; the intervention name; the indication; and the population. For a drug the phase is "Phase 2" or "Phase 3", while a device title may omit the phase or use "Pivotal". The Short Title row holds a brief version of 50 characters or less, and the Protocol Version and Date row reads "Version 1.0 Draft" with the current date.